**Q: I've run enough pipelines to be skeptical. My assumption is that Claude Science does one analysis step at a time along a single path. Fair?**

That assumption doesn't match how Anthropic describes it. The Claude Science product guide says that Claude Science runs end-to-end pipelines in the stage it calls "Analyze," and it names three features of those pipelines. The kernels persist, the agents QC (quality-check) their own outputs, and branching is available for trying alternative approaches. The guide singles out this stage with the sentence "Analysis is where most of the toil lives." It is the middle of three lifecycle stages, between "Discover and plan" and "Polish and publish."